An organization tempted by a large dollar figure can win work that it has no staff to deliver. To head that off, one go/no-go review (the decision on whether to bid) asks about delivery capacity as its check 4, before it considers fit or the chances of winning. That ordering comes from the grant-rfp-writer skill in Anthropic's small-business plugin (knowledge-work-plugins repository), whose gotchas file lists bidding for the money and sorting out staffing afterward as a mistake.